Managed Agents, offered in beta on Claude Platform under the full name Claude Managed Agents, supplies managed infrastructure in place of an agent loop that a developer writes by hand. It accepts migrations from two starting points. One is a custom loop built on the Messages API, where application code calls the model repeatedly. The other is an agent built with the Claude Agent SDK. On Amazon Bedrock, parts of the standard migration steps don't apply as written.